**Can I reuse the `anthropic-version` value from my old cURL snippets?**

*I have a file of cURL snippets from other Claude API work. For registering a Google Cloud Storage bucket through the Admin API, I was going to paste in the version header I already use.*

Compare it first, because this setup has a specific value. Every cURL request for setting up Enterprise Frontier Safeguards (EFS) customer-owned storage on Google Cloud Storage sends version `2026-10-21`, and the beta header always goes along with it, as EFS is in beta:

```bash
-H "anthropic-version: 2026-10-21" \
-H "anthropic-beta: efs-2026-10-01"
```

The two dates differ and are easy to swap: `2026-10-21` is the API version, and `efs-2026-10-01` is the beta value. Each request also needs your `org:admin` access token in the `authorization: Bearer` header.